For half an hour, the developer of a subtitle-polishing service has hunted for a switch that tells Anthropic not to store prompts and responses at rest after the API response returns. The service runs on Claude Platform on AWS.

What she wants is zero data retention (ZDR), here meaning Legacy ZDR, and she gets it by contacting the right people. The contact depends on the platform:

- **Claude Platform on AWS**, and **Claude Models on Google Cloud (Anthropic managed):** the customer's Anthropic account representative.
- **Claude API:** the Anthropic sales team, at https://claude.com/contact-sales.
- **Claude in Microsoft Foundry:** the guidance titled "Legacy ZDR on Claude in Microsoft Foundry," which also explains where ZDR is enabled.

She writes to her Anthropic account representative. Legacy ZDR still allows storage where needed to comply with law or combat misuse.